**Keeping a CI job from waiting forever on a content scan**

A CI job could loop indefinitely on a plugin's content scan, because the Claude Enterprise Plugins API never cuts the wait off. Choose a cap of your own; 15 minutes is a workable example when most scans finish in about 1–2 minutes. Within that cap, request `GET /v1/organizations/plugins/{plugin_id}/versions/{version}` every 30 seconds, and skip the loop entirely if `content_scan` is `null`. Setup and per-build runs share this logic, and the loop exits when `content_scan.status` shows anything other than `processing`.